**`.mcp.json` in a knowledge-work plugin**

`.mcp.json` is the file that holds tool connections in every plugin from Anthropic's knowledge-work-plugins repository. It sits at the top level of the plugin's folder:

```
plugin-name/
├── .claude-plugin/plugin.json   # Manifest
├── .mcp.json                    # Tool connections
├── commands/                    # Slash commands you invoke explicitly
└── skills/                      # Domain knowledge Claude draws on automatically
```

Connectors wire Claude to external tools, such as CRMs, project trackers and data warehouses, through MCP servers. To swap a plugin's connectors, you edit `.mcp.json` so that it points at your specific tool stack.